**Re-approve first, unlink only if needed**

Start with another approval, not with an unlink. Say you asked a customer linked with `billing:attribution` to add `offline_access`, and the code exchange broke on a server error. Direct them to approve once more with the new set of scopes. Should that next exchange come back with `invalid_grant`, fall back to unlinking the customer and having them link afresh. That order is how Claude Platform's Linked billing beta recovers from a 5xx failure in a code exchange for a change of scopes.